A department director has bought AI licenses for her staff and assumes they will pick the tools up on their own. An HR partner asks her when, exactly, that learning is supposed to happen.

Joe Tustin, Principal Technologist for Applied AI at Cyera, gave advice on this point in a Q&A on claude.com about rolling Claude out to 1,500 employees. He said to make sure leaders understand that learning these tools requires time, and that the time will come from either the "work bucket" or the "personal bucket." His reasoning: "We want people to be really proficient at using AI, so we have to invest in enablement."

Steve Klementowski, Cyera's VP of AI, listed what that investment included: about 20 department-specific sessions, office hours twice a week, and someone on call 24/7 from the AI engineering and data side to fix pressing issues.